**Why some Claude Code plugins update on their own and others don't**

If you have never touched an auto-update setting, plugins from `claude-plugins-official` refresh automatically, as do plugins from Anthropic's other official marketplaces and from marketplaces added from claude.ai. Plugins from `knowledge-work-plugins` and `first-party-plugins` don't, and neither do plugins from most other marketplaces. The difference comes from Claude Code's per-marketplace auto-update default, which applies only when no `autoUpdate` value is set in `extraKnownMarketplaces` or in `known_marketplaces.json`.